**What's the env var for Zoom Phone Smart Embed approved domains? Can't find it.**

There isn't one. The Zoom Phone reference in the partner-built Zoom plugin for Claude states that Smart Embed approved domains are configured in the Zoom Marketplace app settings, not in `.env`. To add or change an approved domain, go to your app's settings in Marketplace. The reference lists two Smart Embed variables for `.env`, and neither holds approved domains: `ZOOM_PHONE_SMART_EMBED_URL` is an optional override for the iframe URL, and `ZOOM_PHONE_SMART_EMBED_ORIGIN` is the recommended key for the allowed postMessage origin, set to `https://applications.zoom.us`.